Everything at a regional insurer is hosted with Amazon, and no proxy sits between its applications and its models. A DevOps engineer there needs to know which cloud resources to create so that analysts can use Claude in their spreadsheets.

His case fits the `bedrock` path of the Claude Office add-in's direct cloud setup, which `/claude-for-msft-365-install:setup` walks through. The add-in calls AWS Bedrock directly and authenticates to the cloud provider itself. Provisioning consists of an IAM OIDC (OpenID Connect) identity provider plus an IAM role. The add-in's `manifest.xml` then takes two keys for this path:

- `aws_role_arn`
- `aws_region`

Bedrock also needs `entra_sso=1`, because the add-in acquires the user's Entra ID token to authenticate. An organization that reaches Bedrock through its own LLM gateway uses the `gateway` path instead.